Halfway through a long tutoring session, a developer's app moves from quick vocabulary drills to a difficult essay review. He would like the model's effort setting to change at that point without losing the prompt cache built up over the earlier turns. The per-message effort beta on the Claude API handles this case. He adds a system message carrying `output_config.effort` inside `messages`, and the new effort applies to the turns that come after it while the prompt cache is preserved. The request uses the beta header `mid-conversation-output-config-2026-07-01`. Model support is limited: as announced in the Claude changelog on September 1, 2026, per-message effort works on Claude Fable 5.1, Claude Mythos 5.1, and Claude Opus 5 on the Claude API.